# One Run of Claude Code Action, in Sequence

Claude Code Action, kept in the GitHub repository anthropics/claude-code-action, brings Claude Code to GitHub pull requests (PRs) and issues. It is built on top of another repository, `anthropics/claude-code-base-action`. Its documentation describes a run in five stages.

**1. Trigger detection.** The action listens for two events. One is a comment that contains the trigger phrase, which is `@claude` by default. The other is the assignment of an issue to a specific user.

**2. Context gathering.** Claude analyzes the PR or issue, its comments and the code changes.

**3. Response.** Claude either answers questions or implements changes. An answer comes from analyzing the code and explaining it. Code changes are made on request, and the documentation describes their scale as simple to moderate. Claude can also perform a code review, in which it analyzes the changes in a PR and gives detailed feedback.

**4. Branch management.** The action creates new PRs for human authors, and it pushes directly for Claude's own PRs.

**5. Communication.** Updates are posted at every step to keep the user informed. They all arrive in the same place, because Claude works by updating a single initial comment with progress and results. Posting multiple comments is on the list of things Claude cannot do, so a person following the run reads that one comment as it changes.